**Q: I assumed the instructions in my subagent file always get added on top of Claude Code's normal system prompt when it's used for a teammate. Is that so?**

Only in one of the two display modes. In Claude Code's experimental agent teams, the body of a subagent definition is handled according to how the teammate is displayed:

- **In-process teammate** (viewed through the agent panel): the body is appended to the default system prompt as additional instructions.
- **Split-pane teammate** (running in its own pane): the body is used in place of the default system prompt.

The same definition thus produces different system prompts in the two modes. A body written as a short supplement becomes a replacement for the default prompt when the teammate runs in a split pane.